**A contractor left us an eval for our Claude app. Is a quality checklist only for evals built from scratch, or can I apply one here?**

You can apply it to an inherited eval. The same health checklist works at three moments. For a new eval, its items are construction requirements that the runner, the grader and the case set should meet by default. For an existing eval like yours, it is the verification you run. Before the first full paid pass of something you built, you run it once more.

Check five areas: task design, harness design, metrics hygiene, grader design, and whether the eval can detect the change you are trying to measure.